Improving website engagement and conversions is the stated aim behind managing experiments and personalization workflows through an AI assistant, according to a Claude marketplace listing. The ability comes with a condition: the required permissions must be in place. The connector that offers this management under that condition is the Zoho PageSense MCP connector, also listed as the Zoho PageSense MCP Server.